**Running the self-test, with and without `--mode error`**

`drop_block_probe.py --self-test` takes the target model id through `--model`, plus `--yes`, and checks that the Claude API enforces preserved thinking, the binding of each thinking block to its earlier conversation on models such as Claude Fable 5.2. In the default form, the replay with an edited first user message loses its thinking block. Adding `--mode error` changes the expected result of that replay to a 400.

```text
python3 shared/preserved-thinking-migration/drop_block_probe.py --self-test --model <the target model id> --yes
python3 shared/preserved-thinking-migration/drop_block_probe.py --self-test --model <the target model id> --yes --mode error
```